**Polling with `created_at.gte` or `created_at.gt`**

`created_at.gte` and `created_at.gt` set the lower creation-time bound on the Compliance API's List projects endpoint, `GET /v1/compliance/apps/projects`. They need care in a polling loop, because a newly created project can appear behind projects that were already returned. Start each window well before the moment the previous poll began, then deduplicate the overlapping results by each project's `id`.